**In-process SDK MCP servers in the Claude Agent SDK for Python**

An in-process SDK MCP server is how the Claude Agent SDK for Python implements custom tools, which are Python functions offered to Claude through `ClaudeSDKClient`. Compared with an external MCP (Model Context Protocol) server, it has five advantages. It needs no subprocess management, because it runs in the same process as the application. Tool calls perform better, since there is no IPC (inter-process communication) overhead. Deployment is a single Python process instead of several. Debugging is easier with all code in one process. Finally, tools are direct Python function calls with type hints, which gives type safety.